**DNS addresses in the startup checks of Claude Managed Agents sandboxes**

Startup checks in the `closed` and `gateway` egress modes of self-hosted Claude Managed Agents on Kubernetes try each DNS address below on TCP port 53. A sandbox pod that connects to one doesn't start.

| Destination | Addresses |
| --- | --- |
| NodeLocal DNSCache | `169.254.20.10` |
| Google Cloud's DNS | `169.254.169.254` |
| Amazon VPC's DNS | `169.254.169.253`, `fd00:ec2::253` |
| LocalDNS on Azure Kubernetes Service (AKS) | `169.254.10.10`, `169.254.10.11` |
| Azure's DNS | `168.63.129.16` |